**Q: What do these status emails from the oc-status skill actually ask the outside firm?**

In the litigation-legal plugin of anthropics/claude-for-legal, the oc-status email skeleton has four numbered items:

1. **Status** since the last update captured in the matter's `history.md`: what has moved, what is pending, and any filings, hearings, correspondence or calls.
2. **Upcoming deadlines**, with a request to confirm the coverage plan and any dates to add.
3. **Decisions pending**, taken from open questions in `matter.md` that need outside counsel's input. If there are none, this item is omitted and the list renumbered.
4. **Budget**, measured against the authorization in `matter.md`, with any variance to flag.

A fifth item, a specific ask drawn from the open questions in `matter.md`, is added if it is material and relevant.